**My admin just gave me access to a new model on Amazon Bedrock, but I suspect Claude Code still thinks I can't use it. Does it cache that?**

It can. On Amazon Bedrock and on Google Cloud's Agent Platform, Claude Code runs model checks at startup, and those checks remember which models they found your account unable to invoke. The memory is kept on your machine and lasts for up to a day.

To turn that memory off, set `CLAUDE_CODE_SKIP_MODEL_ACCESS_MEMORY` to `1` before launching:

```bash
export CLAUDE_CODE_SKIP_MODEL_ACCESS_MEMORY=1
claude
```

This variable requires Claude Code v2.1.285 or later, so check your version if it seems to do nothing.